Without a Console Admin API key or an `org:admin` access token, a Claude Console organization still has a way to call the legacy Usage and Cost API. The alternative credential carries whatever permissions its user or service account holds, and its scope must be the organization, since workspace-scoped keys are not valid. That credential is an organization-scoped personal key or service account key.